An Aikido API key is available at app.aikido.dev by going to Settings → Integrations → IDE Plugins. Once the user has that key and has installed the plugin, it is passed as the argument to a setup command in Claude Code:

```
/aikido:setup your-api-key
```

Running this configures the Aikido Security plugin with the key.